Broken gray "Show Image" boxes in a chat reply, in place of freshly generated Canva designs, can come from expired links. The CDN URLs in Canva's autofill response are authenticated and last only minutes, so markdown images built on them, in the form `![](design.canva.ai/...)`, fail before the owner sees the message. This explanation of `design.canva.ai` URLs is given by social-content-engine, one of the skills in the small-business plugin from Anthropic.